# Design note: organization controls for Claude plugins

This note covers the controls that Claude Team and Enterprise organizations have over plugins, the packages that bundle skills, connectors, and sub-agents.

## Code that runs locally

A plugin may include a local MCP server, which is a program that runs on the user's computer with the same permissions as any other program that user runs. Local MCP servers run in Claude Cowork and Claude Code, and they do not run in chat. Members should install plugins only from sources they trust. On Enterprise plans, an admin can restrict which plugins may be installed or disable local MCP servers entirely.

## Scanning

Enterprise organizations with skill scanning turned on have plugins checked for malicious content whenever they are installed or updated. There are two flagged outcomes: a block when the content is malicious, and a caution banner when the plugin may carry risk.

## Sharing and publishing

Plugin sharing has no toggles of its own and uses the skill sharing settings. Owners and Primary Owners manage them at Organization settings > Plugins & skills, on the "Policy" tab.

| Setting | Effect | Default |
|---|---|---|
| Skill sharing | Sharing between specific people | On for Team plans and for Enterprise organizations that haven't changed it; off for HIPAA-ready organizations |
| Share with groups | Sharing with groups (Enterprise plans) | Off |

Organizations that use custom roles have one more step for group sharing: the Share skills with groups capability must be enabled in the custom role.

The Publishing setting, found on the same "Policy" tab, is what lets users publish plugins to the organization library.